**Short reasoning for easy questions, long reasoning for hard ones**

A tricky bug deserves extended reasoning, while a one-fact question needs barely any or none. An application that sends both kinds of request to Claude Opus 5.6 through the Messages API can let the model scale its reasoning to each one. The behavior is named adaptive thinking, and the value `{"type": "adaptive"}` in the `thinking` parameter requests it.